**One file in `workflows/` changes the classification**

Adding a single file to a `workflows/` folder at a plugin's root counts as declaring a workflow, a script that Claude Code can run. A root `.lsp.json` likewise counts as a Language Server Protocol server, and `monitors/monitors.json` as a monitor, a background command that stays running during a session. Hooks of every type and settings applied to the member's app have the same effect. Such elements act wherever the member's session runs, possibly on their own computer, and some can transmit data elsewhere, as a URL-posting hook does. Unless the version is `remote`, the Claude Enterprise Plugins API gives it the `reach` value `privileged`.